**Why a Zoom App behaves differently from an ordinary website**

A Zoom App is loaded inside Zoom's embedded browser, and several of its security rules follow from that arrangement. The Zoom Apps SDK security guide in the partner-built Zoom plugin (anthropics/knowledge-work-plugins repository) states that Zoom Apps must meet security requirements before the Zoom Marketplace approves them. It covers required HTTP headers, Content Security Policy (CSP) configuration, cookie security and token storage.

*Framing.* The app has to permit Zoom to embed it. That permission comes from the `frame-ancestors` directive of the `Content-Security-Policy` header, set to `frame-ancestors 'self' zoom.us *.zoom.us`. The guide marks this directive as critical: when it is missing, the browser blocks the frame and the app does not load.

*Cookies.* The embedded browser is a different origin, so the app runs cross-origin. Cookies therefore need the attribute `SameSite=None`. If it is absent, the browser will not send cookies to the app's server, and sessions break silently. `SameSite=None` in turn requires the `Secure` attribute, so the two are set together. In Express's `cookie-session` middleware they are written `sameSite: 'none'` and `secure: true`.

*Transport.* Every endpoint must be served over HTTPS with TLS 1.2 as the minimum version, and HTTP must redirect to HTTPS. The SSL certificate has to be valid, and a self-signed one will fail. During local development, ngrok supplies HTTPS automatically.

The framing mistake and the cookie mistake show up differently. A missing `frame-ancestors` directive stops the frame from loading at all, while a missing `SameSite=None` breaks sessions without any visible error.